**Where to find an example of a plugin command in the Claude Agent SDK for Python**

A developer who wants to see how a plugin defines a custom command for Claude Code can look at a small sample in the `anthropics/claude-agent-sdk-python` repository on GitHub. The repository's `examples/plugins` directory holds a demo plugin in the folder `demo-plugin`, and inside that folder is a `commands` directory. One Markdown file there, `greet.md`, defines the plugin's Greet Command in plain prose. The full path from the repository root is:

```text
examples/plugins/demo-plugin/commands/greet.md
```